**Q: What does the join call look like for a Linux Zoom recording bot in C++?**

The minimal raw-recording flow in the Zoom plugin's `meeting-sdk/linux` skill (anthropics/knowledge-work-plugins) joins without logging in. It builds a `JoinParam`, sets `userType` to `SDK_UT_WITHOUT_LOGIN`, and fills four fields of `join_param.param.withoutloginuserJoin`: the meeting number, a display name, the meeting password in `psw`, and the OBF token in `app_privilege_token`. It then calls `Join` and throws unless the result equals `SDKERR_SUCCESS`.

```cpp
JoinParam join_param;
join_param.userType = SDK_UT_WITHOUT_LOGIN;
auto& params = join_param.param.withoutloginuserJoin;
params.meetingNumber = meeting_number;
params.userName = "Recording Bot";
params.psw = meeting_password.c_str();
params.app_privilege_token = obf_token.c_str();

SDKError join_err = meeting_service->Join(join_param);
if (join_err != SDKERR_SUCCESS) {
    throw std::runtime_error("join_failed");
}
```

When the bot needs to look up that OBF token, the skill says to chain `zoom-rest-api`.